**Which role carries a screenshot failure?**

Building raw JSON for Claude's computer use tool (`computer_toolset_20260801`). The display was locked, so `screenshot` produced nothing. The user didn't say anything, so is `user` really the right role for the report?

**Answer:** Yes, it's `"role": "user"`. The message's content holds a `tool_result` block that points back to the `screenshot` call through `tool_use_id`, names the toolset, sets the error flag, and explains the failure in text:

```json
{
  "role": "user",
  "content": [
    {
      "type": "tool_result",
      "tool_use_id": "toolu_01A09q90qw90lq917835lq9",
      "toolset_name": "computer",
      "content": "Error: Failed to capture screenshot. Display may be locked or unavailable.",
      "is_error": true
    }
  ]
}
```

Replace the sample ID with the `id` of the `tool_use` block that Claude sent. A successful capture returns an image block as content, whereas this failure returns a string.